**Finding a week's drafts and the record of skipped matters**

Counsel looking for the status emails drafted to outside firms on a given date open a folder named in `[YYYY-MM-DD]` form under `~/.claude/plugins/config/claude-for-legal/litigation-legal/oc-status/`. Inside, each `[slug].md` file holds exactly one email for one matter. Anyone wondering why a matter has no draft can check `_summary.md` alongside them, which notes what was run, what was skipped and the reasons. This layout is produced by oc-status, a skill in the litigation-legal plugin from Anthropic's claude-for-legal repository.